**Can we preinstall Claude Code in the hosted sandboxes we sell to customers?**

Yes, with conditions. Preinstalling or running Claude Code inside your own products or services, such as hosted sandboxes or other agent infrastructure, requires that you agree to Anthropic's Commercial Terms of Service. You must also meet two requirements:

1. You leave the Claude Code binary unmodified.
2. You do not pay for, resell, or intermediate Claude usage on behalf of your end users.

The second point rules out bundling Claude usage into your sandbox price and covering it yourself. These rules are the default and apply unless you and Anthropic have mutually agreed on other terms.